**Q: In the claude-cookbooks desk_agent eval, if the Acme Insurance customer is 0% at fault, the deductible gets waived, right?**

Not on that fact alone. Step 9.6 of the fictional Acme Insurance desk settlement procedure sets two conditions for the fault-based waiver, and both must hold: the insured is 0% at fault, and the other carrier has accepted 100% liability. Where section 3.1 of the manual gives no waiver, the deductible is subtracted from the vehicle amount, which is the adjusted repair cost or, for a total loss, the total-loss figure worked out in step 9.5. The subtraction stops at zero, so a deductible larger than the vehicle amount leaves $0 and never a negative number.